**We want to tear down our Bedrock test setup every Friday and rebuild it on Monday. Can the same Managed Agents agent come back after a Terraform destroy?**

No. With the Anthropic Terraform provider on Claude Managed Agents on Amazon Bedrock, `terraform destroy` archives an `anthropic_beta_bedrock_agent` permanently, so Monday's apply won't revive it. The other two beta types are deleted rather than archived: destroy removes an `anthropic_beta_bedrock_memory_store` or an `anthropic_beta_bedrock_memory`.

Your Friday job also has to deal with deletion protection, which Bedrock agents and memory stores both have. While a resource's `deletion_protection` argument is on, and it defaults to `true`, the plan fails and nothing is destroyed. Since the provider reads that setting from state, turn it off in one apply and run the destroy afterward.